**Client tools: your code does the execution**

A client tool in the Claude API is a tool that runs in the developer's own code base. Claude requests it through a `tool_use` content block in a Messages API response, and the application takes over from there. It extracts `name`, `id` and `input` from the block, runs the tool that corresponds to that name, and then sends a new request that continues the conversation. In Python, the three values are attributes of each block in the SDK's response object:

```python
for block in response.content:
    if block.type == "tool_use":
        print(block.name, block.id, block.input)
```